Time spent learning AI tools is drawn from one of two places, the "work bucket" or the "personal bucket," and leaders need to understand that the time is required. It follows that a company wanting employees who are proficient with AI must put investment into enablement. This advice was given in a Claude customer Q&A by Joe Tustin, who is Cyera's Principal Technologist for Applied AI.